Sampling parameters should be left out of Claude API requests to Claude Fable 5.2. Three are covered by this rule: `temperature`, `top_p`, and `top_k`. Certain values of them make the request return a 400 error, so the recommended practice for `claude-fable-5-2` is to omit all three. A shared request builder that adds any of these fields by default should skip them for this model.